Priya, a backend developer on a Mac, was tidying her home folder and found unfamiliar files in `~/.mcp-inspector`. She had never started a background service herself and wondered what had created them.

They come from `mcpdod`, the daemon behind the MCP Inspector v2 `mcpdo` command. It keeps MCP connections open between commands and starts automatically the first time a command needs it. The daemon writes four files of its own, all inside the daemon directory:

- `mcpdod.sock`, the socket that commands use to reach it (Unix only)
- `mcpdod.lock`, the single-instance lock
- `mcpdod.token`, the bearer token for those commands
- `mcpdod.log`, its stderr

The directory is `MCP_INSPECTOR_DAEMON_DIR` if set, then `MCP_STORAGE_DIR`, then `~/.mcp-inspector`. A Windows colleague would see no `mcpdod.sock`, because the daemon uses a named pipe there.